Runners using a marathon-training app ask what to wear, and Claude requests the temperature through a custom tool. The developer's first attempt passes the reading back as an ordinary chat sentence: "The weather function said 15 degrees." Nothing ties that sentence to the call.

The Claude API has a dedicated block for tool output, sent in a `user` message:

```json
{
  "role": "user",
  "content": [
    {
      "type": "tool_result",
      "tool_use_id": "toolu_01A09q90qw90lq917835lq9",
      "content": "15 degrees"
    }
  ]
}
```

`type` is always `tool_result`. `tool_use_id` copies the `id` of the `tool_use` block being answered, which is how the result is matched to the request. `content` carries the tool's output and is optional. `is_error` is optional too; the app sets it to `true` when the tool failed or when the call was invalid, and a successful result like this one leaves it out.